**New to this. Once Claude Code is connected to Chrome, do I need to write selectors or some kind of automation script to tell it what to click?**

No script is needed. In a Claude Code session connected through the Claude in Chrome extension (started with `claude --chrome` in the CLI), you describe the browser task in ordinary language at the prompt. A good first test has Claude search the Claude Code docs site:

```text
Go to code.claude.com/docs, click on the search box,
type "hooks", and tell me what results appear
```

Claude opens a new tab and begins the task there, in a visible window you can watch. Claude Code may ask for permission before a browser action; approve it so the task can go ahead.